`com.anthropic.claudescience` was the bundle identifier of the Claude Science desktop app on a Mac when it ran in its own window. Because of that identifier, macOS treated the windowed app as a different app from Claude Science in a browser tab. Admins needed to add an entry for `com.anthropic.claudescience` to any Privacy Preferences Policy Control (PPPC) profile that granted Claude Science access. The desktop app is now closed, and Claude Science is in Claude.